**Q: If I request a whole month, is the user count just the daily numbers added together? Someone who uses a connector every day would be counted thirty times.**

No, that person counts once. In the Claude API's Get Connector Usage endpoint, `distinct_user_count` is the number of distinct users who used the connector on the requested day. In date-range mode it is recomputed as an exact distinct count over the window and is never a sum of per-day values.

```
GET /v1/organizations/analytics/connectors?starting_date=2026-07-01&ending_date=2026-08-01
```

This request covers all of July 2026, because `starting_date` is inclusive and `ending_date` is exclusive. The endpoint is available on a Claude Enterprise plan and requires an API key with the `read:analytics` scope.